# Five mistaken assumptions about tool calls in Inference hooks

Inference hooks, a Claude Enterprise feature, send tool call frames to your AI security server for an allow or deny verdict. Each statement below is false.

**"Every tool call shows up in a frame."** Some calls might be left out. When a response contains only calls of that kind, no tool call frame is sent.

**"Approving code execution approves whatever the code calls."** Code that Claude runs in the code execution tool can make its own tool calls, and Anthropic submits those in separate tool call frames before they run.

**"The frame shows what the tool returned."** It shows arguments only. Output reaches your server when it is sent back to Claude in a later prompt frame, normally as a `tool_result` block. Some results are swapped for a placeholder or omitted. In Claude Code and Cowork, a result arriving while Claude is busy with something else can appear in a `text` block of a `user` message.

**"A familiar tool name is enough to allow a call."** Two tools can share a `tool_name`, and they can share `tool_info.type`, the value describing who runs or provides the tool. Neither justifies an allow by itself. Confirmation of a server's address takes an `origin` together with `verified_origin` set to `true`.

**"No `origin` means nothing external is involved, and `false` means the origin is fake."** The `origin` field, found on some third-party tools, gives the scheme, host, and non-default port of the server's URL, and it can point to a private or local address such as `localhost`. Its absence means unknown, not safe. The `verified_origin` flag comes with every `origin` and is `true` only when Anthropic connects to the server itself; `false` says no more than that Anthropic hasn't confirmed it.